Analysts at a logistics firm copy broken scripts into a chat window, wait for a suggestion, then retype the fix by hand. Their platform engineer would like them to name the file and let Claude work on it directly.

The text editor tool lets Claude view and modify text files. It is turned on through the `tools` list of a Messages API request, with a `type` and a `name`. Using the Python SDK and `claude-opus-5-6`:

```python
client = anthropic.Anthropic()

response = client.messages.create(
    model="claude-opus-5-6",
    max_tokens=1024,
    tools=[{"type": "text_editor_20250728", "name": "str_replace_based_edit_tool"}],
    messages=[
        {
            "role": "user",
            "content": "There's a syntax error in my primes.py file. Can you help me fix it?",
        }
    ],
)
```

The tool runs client-side, so the engineer's code still has to carry out each command that Claude requests and send back the result.